On a shared build machine, a game-localization lead wants to try Claude Opus 5.6 on Amazon Bedrock from the terminal with her token, without touching the AWS credentials stored there.

The latest `ant` CLI covers this with two variables. `ANTHROPIC_BEDROCK_REGION` routes the request to `bedrock-runtime`, and `AWS_BEARER_TOKEN_BEDROCK` makes the CLI use the bearer token instead of the default AWS credential chain:

```bash
AWS_BEARER_TOKEN_BEDROCK="your-bearer-token" \
  ANTHROPIC_BEDROCK_REGION=us-west-2 \
  ant messages create \
    --model us.anthropic.claude-opus-5-6 \
    --max-tokens 1024 \
    --message '{role: user, content: "Hello!"}'
```

Several settings outrank the region and can send the request elsewhere, so they stay unset: `ANTHROPIC_API_KEY`, `ANTHROPIC_AUTH_TOKEN`, an `ant` profile (`--profile` or `ANTHROPIC_PROFILE`), Workload Identity Federation variables, and other cloud platforms' settings. Running `ant auth status` with the same region setting should show the `Bedrock` row as `(active)`. Claude Opus 5.6 is a Covered Model, so its data retention requirement must be met before the call.